Jake Brereton, COO at LaunchNotes, said in Anthropic's case study that "most engineering tools today target either VPs and CTOs with analytics dashboards or individual contributors with coding assistance." In his view, the middle management layer, which keeps engineering teams aligned and productive, has been overlooked. Brereton said of that layer, "That's where we're heading, with Claude in Amazon Bedrock as our backbone."